**Q: I've built Celigo integrations for years and mostly work in Mapper 2.0. Does the Celigo plugin for Claude have a dedicated command for field mappings, and what does it handle?**

It has one, the `/celigo-mapping` slash command. The Claude marketplace listing for the Celigo plugin says that this command builds a Celigo field mapping, and it names Mapper 2.0 / Transformation 2.0. Four things fall within the command's coverage: extracts, lookups, conditionals, and response mapping.